An in-house lawyer inherits a supplier negotiation from a colleague: forty messages in one thread, with a Word contract and an Excel pricing sheet attached along the way. He has started a handwritten list of what was agreed and who still owes a response.

Claude for Outlook can produce that list for him. The add-in, available on Pro, Max, Team, and Enterprise plans, summarizes long threads into decisions made, open items, and who owes what. The summary carries per-email citations, so he can trace a point back to the message it came from. Claude also reads `.docx` and `.xlsx` attachments inline, which means he does not need to open the contract or the spreadsheet first. He selects a message in the thread, selects the Claude button, and asks for a summary that covers both attachments.